**Does every plugin have to live inside the marketplace repo? We'd like our Claude Desktop on 3P catalog to include one that another team maintains elsewhere.**

It can live elsewhere. In a git-hosted plugin marketplace for Claude Desktop on 3P, a plugin's `source` in `marketplace.json` can point at a different git repository. That repository can be on the same git host as your marketplace, or on `github.com`, `gitlab.com`, or `bitbucket.org`.

Check who controls the other repository. If your organization doesn't control it, give the `source` a full commit SHA in its `sha` field.